A company that runs its own Git server, or keeps code on a host other than GitHub, can still have Claude scan that code for vulnerabilities. Such repositories are connected with an auth token, and self-hosted Git servers qualify when they are publicly accessible. Repositories on GitHub.com and GitHub Enterprise Server work as well. All of these can be used to create a project in Claude Security, the Enterprise-plan beta.